# Design note: the cache key for MCP list endpoints

Model Context Protocol (MCP) clients learn what a server offers through list endpoints: `tools/list`, `resources/list` and `prompts/list`. This note explains when those results can be cached, following SEP-2567 (created 2026-03-11, status Final).

**The obstacle.** While MCP had protocol-level sessions, any list might vary by session. A result obtained in one session carried no guarantee for the next, so a safe client treated every list endpoint as potentially session-scoped and fetched it again for each new session. This held even for servers whose tools were fixed at build time.

**What implementers ran into.** SEP-2567 cites two cases. The MCP Python SDK's design issue on client-side list caching (modelcontextprotocol/python-sdk#2108, February 2026) left this question open: "what is the cache key — per-session or per-server-URL?" Gateway implementers (agentgateway/agentgateway#1510, April 2026) shipped per-session caching because the specification did not let them assume validity across sessions.

**The condition that makes caching work.** If a list is a function only of the server deployment and the authenticated principal (the identity the request is authenticated as), a client can cache it and invalidate it on an explicit signal. SEP-2549 specifies that signal in two parts: a TTL (time to live) that the server advertises, plus `notifications/*/list_changed`.

**The dependency between the two proposals.** SEP-2549's caching model is sound only if the list does not also vary per session. Removing sessions, as SEP-2567 does, makes the model safe.

**Why optional sessions fall short.** Sessions were mandatory in the specification when SEP-2567 was written. The proposal states that uncacheable lists and the other session-scoping problems, such as undefined session lifetime, remain when sessions are merely optional.

SEP-2567 is kept as a record of the accepted design. The current MCP specification is authoritative for implementers.